The SDK and the Message Batches API are two of the features with special rules under Resumable Messages; tools and message threads are others. Resumable Messages is the Claude API beta (header `resumption-2026-10-08`) that lets a paused turn be resumed. One SDK behavior concerns streaming. A raw stream does not fill `incomplete_content`, the list that shows an unfinished block, but the SDK's streaming helpers move an incomplete block out of `content` and into that list. The Message Batches API has its own rules, which apply when batches are used together with the beta.